Daniel is a backend developer at a telehealth startup. His prototype summarizes made-up visit notes by calling Claude directly through Anthropic, and the team now wants to move it to real patient records.

Using Anthropic's first-party (1P) API with protected health information (PHI) takes two steps on the organization's side. First, the organization's Primary Owner signs a Business Associate Agreement (BAA) with Anthropic. Then the organization reaches out to its Anthropic contact or the Sales team to get this turned on. The signature is only the first half, so Daniel should keep to test data until both steps are done.

He also has to check his own code. Not all API features are covered under the BAA. Anthropic's Implementation Guide has the full list of eligible and non-eligible features, and Daniel can compare each feature his app calls against it.